Bookmarks, meeting notes and a half-finished spreadsheet make up the setup checklist at a fertility clinic network. Its developer is wiring Claude into a patient-message router through the Claude API, while the operations staff hold Claude Enterprise seats. She wants one authoritative document on how things must be configured when patient information is involved.

Anthropic publishes it as the HIPAA Implementation Guide, found in the Anthropic Trust Center at https://trust.anthropic.com/resources. The full guide covers Claude Enterprise and configuration requirements, which goes beyond the description of HIPAA readiness for the Claude API alone. HIPAA readiness is the arrangement for organizations that handle protected health information (PHI). The developer can replace her home-made checklist with the guide, and still use the feature eligibility table to see which API features the arrangement covers.